**Q: Exactly which graders does `claude plugin eval` leave out of the score when it compares with and without my plugin?**

In a two-arm run, where Claude Code runs each case with the plugin loaded and without it, the excluded graders include:

- Every `tool_used` grader whose `tool` is `Skill`.
- Every `regex` grader with `target: mock_calls` and every `llm` grader with `focus: mock_calls`, when each mocked MCP server in the case is one your plugin declares.
- Any grader you mark `arm: with-only`.

These are reported with `scored: false` and appear in the with-plugin arm as pass/fail indicators only. If every grader in a case falls in that set, they're scored normally instead, since nothing would be left to score. Setting `arm: both` scores a grader in both arms, and `--ablation none` excludes nothing.